`organization_id` is an optional string argument of the `anthropic_beta_plugin_marketplace` data source in the Anthropic Terraform provider. With a `read:org_audit` or `read:compliance_org_data` key that was created for all of a parent organization's linked organizations, it selects a child organization of that parent to read instead of the organization the key was created in. The child is given as its UUID or its `org_`-prefixed ID. Anything that fits neither form returns a 400.

```hcl
data "anthropic_beta_plugin_marketplace" "example" {
  marketplace_id  = "marketplace_..."
  organization_id = "org_..."
}
```